# Images in a Claude request from C#

The Anthropic C# SDK represents a picture in a message as an `ImageBlockParam`. Where the picture comes from is decided by the block's `Source` property, which accepts three types. `Base64ImageSource` carries the image bytes inline as base64 text. `UrlImageSource` holds the address of an image. `FileImageSource` refers to a file by its Files API id.

A picture on the local disk fits the base64 form. The program reads the bytes and encodes them, then states the media type alongside the data:

```csharp
string imageData = Convert.ToBase64String(File.ReadAllBytes("chart.png"));

var local = new ImageBlockParam { Source = new Base64ImageSource { Data = imageData, MediaType = MediaType.ImagePng } };
```

A picture that is already hosted needs no encoding step, because its source object is given the `Url`:

```csharp
var remote = new ImageBlockParam { Source = new UrlImageSource { Url = "https://example.com/chart.jpg" } };
```

The two forms can be mixed. One user message may contain a base64 image, a URL image and a `TextBlockParam` with the question about them, all in the same list:

```csharp
var message = new UserMessageParam
{
    Content = new List<ContentBlockParam>
    {
        local,
        remote,
        new TextBlockParam { Text = "What is in these images?" },
    },
};
```

The explicit `new List<ContentBlockParam> { ... }` is required. `Content` on `UserMessageParam` rejects a bare collection expression such as `[local, remote]`, and the compiler reports error CS9174. The same list type holds documents and search results when a message includes them.